**Q: Before sending anything, how can I estimate how many input tokens the advisor model will read on the Claude API?**

Count it separately. Token counting on a request that contains the advisor tool (type `advisor_20260301`, beta) returns only the first-iteration input tokens of the executor, the model that does the task. The advisor it consults is not included.

For a rough figure, pass the same messages with `model` set to the advisor model. In Python, where `messages` is your request's message list:

```python
client.beta.messages.count_tokens(
    model="claude-opus-5-6",
    messages=messages,
)
```

The equivalents are `client.beta.messages.countTokens()` in TypeScript, `ant beta:messages count-tokens` in the CLI, and `POST /v1/messages/count_tokens` with curl. Treat the result as an approximation of the advisor's input.